One scope change on a Claude Platform OAuth app has no undo, so consider it before tidying an older app's settings. The app in question uses Linked billing, a beta feature that bills a product's Claude usage to each linked customer's own Claude organization. If an Admin takes the deprecated billing scope off the app through the Claude Console's **Permissions** tab, it cannot be restored afterward. The scope with this one-way removal is `org:billing_attribution`.